When a request through an Anthropic Workspace doesn't specify an inference geo, the workspace's default applies: 'global' unless it was set to the other available value, "us". The choice has to appear among the workspace's permitted geos in `allowed_inference_geos`, except when those are `"unrestricted"`. In the Anthropic Terraform provider, this default is set with `data_residency.default_inference_geo` on `anthropic_beta_workspace`, and taking the argument out of a configuration leaves the current setting as it is.